**Meetings assistant never showed up. Where's the reason logged?**

Find the `meeting_assistant_updated` activity with `action` set to `join_failed` in the Compliance API feed, then read `join_failure_reason`. That field says why the Claude Meetings assistant did not join, and it is populated only for the `join_failed` action. It has seven possible values: `assistant_error`, `audio_check_failed`, `not_admitted`, `stopped_before_join`, `unspecified`, `verification_challenge` and `wrong_account`. Fetch the activity type like this and pick out the `join_failed` records from the results:

```
GET /v1/compliance/activities?activity_types[]=meeting_assistant_updated
```

On records with any other action, such as `joined` or `ended`, `join_failure_reason` is not set.